`sandbox.network.allowAllUnixSockets` is a Boolean Claude Code setting that defaults to `false`. At `true`, sandboxed commands can connect to every Unix socket, including the Docker socket, which can give control of the host. At `false`, the sandbox blocks Unix-socket connections: on macOS everything except the paths listed in `allowUnixSockets`, and on Linux and WSL2 by means of the seccomp filter.

```json
{
  "sandbox": {
    "network": {
      "allowAllUnixSockets": true
    }
  }
}
```